Web fetch, the tool through which Claude reads webpages and PDFs, is offered on four platforms: the Claude API, Claude Platform on AWS, Claude Models on Google Cloud (Anthropic managed), and Microsoft Foundry. They carry it with and without dynamic filtering, the option in which Claude filters fetched content with code. One limit applies on Microsoft Foundry. Azure-hosted deployments accept only `web_fetch_20250910`, which has no dynamic filtering, response inclusion or cache bypass, whereas Anthropic-hosted deployments accept every version.